One predictable folder for an agent's finished files requires two things on a self-hosted Claude Managed Agents (beta) worker: the folder's full path written in the agent's system prompt, and write access for the worker's file tools. The simple choice is a subfolder of the working directory; if that is `/workspace`, `/workspace/outputs` qualifies. A folder anywhere else rules out the `ant` CLI worker. It takes an SDK worker whose `allowed_roots` (TypeScript: `allowedRoots`; Go: `AllowedRoots`) includes that folder.